**Does enabling Inference hooks create a second store of our conversations on Anthropic's side?**

No. The Inference hooks system, which routes a Claude Enterprise organization's governed requests to its AI security server for a verdict, keeps no copy of its own of prompt or response content. It stores two things: your hook configuration, and metadata about hook activity, such as verdicts, timestamps and request identifiers.

That doesn't mean conversations go unstored. Whichever Claude product your people use continues to store prompts and responses under its own data retention rules, and this is the case with hooks on or off. On claude.ai, for example, even a message that a hook blocks stays in the conversation.